To optimize costs without giving up performance on harder work, a security company can route simple tasks to a smaller model and save a different model for demanding ones. One Anthropic customer did this by assigning simpler summarization to smaller models such as Haiku and more sophisticated analysis to Claude 3.5 Sonnet. The account of this split comes from Jack Naglieri, founder of the cloud security monitoring company Panther, in Anthropic's case study.